**Q: Is there any way to adjust effort 100K tokens into a Claude chat without paying to re-cache everything?**

Change it per message rather than at the top level of the request. Anthropic tested this on October 20, 2026, on Claude Fable 5.1, Claude Opus 5.5, Claude Sonnet 5.5, and Claude Haiku 5.5. With a per-message effort change, the request read all 101,000 tokens of the conversation from the prompt cache and wrote none, the same result as a request with no change at all. The setup was the Messages API with no tools, adaptive thinking, each model's default effort, the 5-minute cache, a cache breakpoint on the system prompt, and automatic caching. Two conversations per model gave the same result.